A classified-ads site has Claude review each new listing. Nearly all are ordinary, like a used sofa or a bicycle, while a few are ambiguous enough to need careful judgment. The developer runs an expensive model on everything for the sake of those few.

A workload of mostly routine cases with a few hard ones fits the advisor tool in the Claude API. A cheaper model acts as the driver and handles the listings, consulting the advisor when a case is hard.

The design depends on knowing when to consult. A cheap signal, such as a listing's category or a user report, can gate the consult. Without one, the driver is left to spot hard cases itself, and that is the situation to watch. As a multi-model architecture this exchanges cost for intelligence, so it is tried after the free wins and validated against an eval.